**Q: How do I figure out which of the 4Ds to work on first?**

Claude Academy's AI Fluency for Builders course has an exercise for this. It uses your builder brief, a document you create in the lesson before the one on the 4D Framework for AI Fluency. Read through the brief and mark each goal, concern, or task with the competency it most relates to:

- **Delegation:** what AI should and shouldn't handle in your builds
- **Description:** communicating requirements and intent clearly
- **Discernment:** evaluating or trusting AI's output
- **Diligence:** responsibility, testing, and accountability for what you ship

Then see which tag appears most. That competency is where your attention is already focused, and usually where you will see the fastest gains.